**When the Rust MCP client lists tools and then exits**

If the Rust client of the Model Context Protocol (MCP) "Build an MCP client" tutorial connects, shows the server's tools and quits with instructions about a key, then `ANTHROPIC_API_KEY` is either unset or empty. The key can come straight from the environment, so exporting it is one solution. The other is a file in the client's working directory holding the line below. That file, which the client does not require, is `.env`.

```text
ANTHROPIC_API_KEY=your-api-key-goes-here
```